`axt-verify` users and maintainers of custom verifiers follow different timelines when Anthropic replaces the ECDSA signing key of the Access Transparency log (beta, Compliance API). Both timelines hinge on the switch date, the day the new key starts signing. Upgrade `axt-verify` on that date, which is also when the release carrying the new key is published. For a verifier you maintain yourself, add the new fingerprint and its switch date before that date arrives.